**Reading the required crate version from the feature name in Rust**

Before adding OpenTelemetry crates to a Rust project that traces Claude calls, look at the feature enabled on the Anthropic SDK. The suffix of that name states the version the crates have to match, so `0_33` means 0.33. A project without the OpenTelemetry SDK so far puts `@0.33` on each crate:

```bash
cargo add opentelemetry@0.33 opentelemetry_sdk@0.33 opentelemetry-stdout@0.33
```

The feature that sets this version is `opentelemetry-0_33`.